**Runbook: "Agent not found." from `ant beta:agents retrieve`**

*Applies to:* jobs that fetch a Claude Managed Agents agent through the `ant` CLI.

**1. Confirm the failure.** An API error makes `ant` exit with code 1. Look in the job's stderr log, because the entire error report is written there. It begins with the method, URL and response status, and the response body follows.

**2. Reduce the body to its message.** Repeat the call with an error filter:

```bash
ant beta:agents retrieve --agent-id agent_011CZZVDfwpymJkThABEftc3 \
  --transform-error error.message --raw-output
```

If no agent has this ID, you see:

```text
GET "https://api.anthropic.com/v1/agents/agent_011CZZVDfwpymJkThABEftc3": 404 Not Found
Agent not found.
```

`--transform-error` does for error responses what `--transform` does for successful ones, and `--format-error` is the matching counterpart of `--format`. The message has no quotes around it because `--raw-output` applies to transformed errors just as it applies to results from `--transform id`.

**3. If the whole body appears instead.** Check the expression for a typo. A `--transform-error` value that matches nothing makes the CLI print the complete response body, so you can read the real field names from that output.

**4. Compare the ID with the lock file.** For resources managed with `ant apply`, open `claude-lock.json`. Find the entry under `resources` that is named after the agent's file, for example `./agents/summarizer.md`, and read its `id`. If the job uses a different value, replace it with this one and run the retrieve command again.